Each preview environment of a conference-agenda app gets a temporary trace target, and a teardown job removes it afterward. The job confirms success by comparing the identifier in the reply with the one it stored. After a move off beta code, that comparison fails although the target is gone.

These targets are Claude telemetry destinations, OpenTelemetry endpoints that the Claude API sends spans to. The response to a delete request names its identifier differently depending on the header `anthropic-beta: telemetry-destinations-2026-08-11`. With the header, the field is `id`. Without it, the field is `telemetry_destination_id`.

The teardown job should read `telemetry_destination_id`. That also applies when it uses an upgraded Anthropic SDK or CLI and still calls the methods under `beta`, since those send no header and return only the new name. SDK and CLI versions released during the beta still send the header and receive `id`.